**Q: Our whole team logs in to the build server with one shared SSH account. It's always been fine. Any problem now that Claude Desktop can resume sessions from there?**

Yes, give each person their own SSH user. With `/resume` in Claude Desktop 6.28899.6 or later on Amazon Bedrock, users list and continue Claude Code sessions saved on a Linux or macOS host, and people who share an SSH user see each other's sessions. If someone selects a colleague's session, Claude Desktop copies that conversation to the selecting user's device. It then writes in the colleague's file on the host, because a resumed session continues in the same file.